Players ask a board-game rules assistant about edge cases, and the rulebook sits in the system prompt with a cache marker on it. The developer isn't sure which cache settings to repeat on follow-up turns.

With message threads on the Claude API (beta, header `message-threads-2026-08-12`), placement decides it. A `cache_control` breakpoint on `system` or `tools` travels with those fields, so it goes out once, on the `"thread": {"type": "create"}` request. The top-level `cache_control` is a fixed field and appears, unchanged, on every request, including each continue:

```python
reply = client.beta.messages.create(
    model="claude-opus-5-6",
    max_tokens=1024,
    cache_control={"type": "ephemeral"},
    messages=[{"role": "user", "content": "Can I trade on another player's turn?"}],
    thread={"type": "continue", "previous_message_id": first.id},
    betas=["message-threads-2026-08-12"],
)
```

Here `first` is the create response. That top-level setting caches nothing until the full conversation, counted together with `system` and `tools`, reaches the minimum cacheable length.